**Where subagents and lifecycle callbacks are configured**

Two separate needs map to two one-word options in the Claude Agent SDK. A developer who wants to define subagents for a session puts those definitions in `agents`. A developer who wants callbacks to run at lifecycle points registers them in `hooks`. Since neither name contains more than one word, there is no camelCase or snake_case variant to remember: TypeScript and Python spell them the same way.